Replying to a bad Claude Code response with a correction has a drawback: the failed attempt stays in context, and later answers can become anchored to it. The approach that usually gives better results is to return to before that turn and ask again with a more specific prompt. Going back this way is called rewinding, and you do it by pressing Esc twice or running `/rewind`.